**Balancing identities in the lbo-model skill**

A Leveraged Buyout (LBO) model rests on several equalities, and the lbo-model skill in the model-builder plugin of Anthropic's financial-services GitHub repository has Claude test them once a template has been filled in.

The first group concerns paired sections. Sources and Uses must match exactly, as must Assets and Liabilities. One line usually serves as the plug, the item calculated as the difference so that the two sides agree. When totals that should match do not, the skill's remedy is to make sure one item plays that role. If the model includes a balance sheet, three more conditions apply: Assets = Liabilities + Equity, each period opens at the balance on which the prior period closed, and a check row is present and reads zero.

The second group covers movement over time. A supporting roll-forward schedule must satisfy Beginning + Changes = Ending and link correctly to the main statements. When a beginning balance differs from the previous ending balance, the links between periods need verifying. A cash flow statement, if the model has one, must start from the correct income figure, add or subtract non-cash items appropriately, carry working capital changes with the right signs, and satisfy Ending Cash = Beginning Cash + Net Cash Flow.

Signs are a listed hazard. An inconsistent convention turns additions into subtractions or the reverse, and the skill's fix is to follow the template's own convention throughout.

The checklist also includes a formula validation step, which has to report success with zero errors:

```bash
python /mnt/skills/public/xlsx/recalc.py model.xlsx
```